Seeing a lead agent pause for its subagents after the harness has stopped forcing it to wait is expected with Claude Fable 5.1. The model frequently waits even when it is free to continue. Time is saved in those runs where it picks up other work, and those runs are what bring down average completion time on coding tasks. Developers evaluating non-blocking delegation should expect the gain in some runs and not in all of them.